**Before migrating models, I want to know which ones reject old thinking blocks once a `tools[]` entry has been edited. Is it only for certain accounts?**

On four models it applies to every account: Claude Opus 5.6, Claude Sonnet 5.6, Claude Fable 5.2 and Claude Mythos 5.2. Editing a tool's entry in `tools[]` mid-conversation invalidates the thinking blocks from earlier turns, and sending those blocks back to one of these models returns a 400. Don't treat the list as exhaustive, because other models that run the same check may return the error too. The edit also restarts the prompt cache. To avoid both, leave `tools[]` as first sent and change definitions through a `tool_addition` block with a `tool_definition` (beta `inline-tools-2026-09-15`), or start a new conversation with the new text.